**Async tools and the Managed Agents session budget**

Async tools add a second checkpoint to the session budget, the hard spend cap in Claude Managed Agents (beta). In a session that has them, the platform checks the cap before each tool call as well as before each model request. New calls don't run once the session has reached the cap. Open work, including a call that you allow at the cap, can keep adding to list cost (consumption at public list rates) until it ends.